Holding an admin role in Claude covers only half of the access needed to connect an Azure key. An Organization Admin on Claude Platform, or an Owner or Primary Owner on Claude Enterprise, satisfies the Claude side, and Enterprise organizations should also know which features change or turn off. Azure separately calls for permission to create keys in the vault, assign RBAC roles on it, and create service principals in the Entra tenant (Application Administrator, Cloud Application Administrator, or an equivalent custom role). Both sets are prerequisites for customer-managed encryption keys (CMEK) with Azure Key Vault.